`permissions.defaultMode` sets the starting permission mode for Claude Code sessions, but two of its values don't work at project level. In a project's `.claude/settings.json` or `.claude/settings.local.json`, neither `"auto"` nor `"bypassPermissions"` takes effect. For `"bypassPermissions"` placed in one of those two files, the session starts in Manual mode (config value `default`), provided no other settings file sets `defaultMode`.